# Choosing a Claude Tag request for a bug in Slack

Claude Tag handles several kinds of bug work for engineering teams, from reproducing an issue and opening a draft pull request to watching channels, tracing causes and following CI. Match the request to the situation.

**One report, and you want it fixed.** Ask Claude to reproduce the bug, fix it and open a draft pull request.

**The report is in a general channel, away from the code's owners.** Fork the thread into their channel with the `!fork` command and place the fix request in the fork. The owners then see the work as it happens, and the original thread receives a link to follow. Both channels have to be public, and you and Claude both need to be in the target channel.

**Reports outpace triage.** Set up standing work, meaning an ongoing instruction for the channel:

```text
@Claude when a bug report lands in this channel, try to reproduce it. If you can, open a draft PR and tag the area owner; if you can't, reply with what you tried.
```

Each report gets an answer, either a draft or a list of attempts.

**You want to understand a failure before deciding anything.** Request the cause alone:

```text
@Claude why is this failing? Trace it to a cause and post what you find — diagnosis only, no fix.
```

The team keeps the decision about what happens next.

**A pull request already exists and you are waiting on CI.** Have Claude watch it. Claude subscribes to the pull request and posts in Slack when CI status changes, whether Claude or a person opened it.